Suppose a team lists its ideas for a smaller Claude API bill: cache prompts, tidy input and output tokens, clean up the agent loop, batch the work, set a budget, change effort, switch models, or split the job across several models. The first ideas, through batching, reduce payment with no loss in output quality, and they are known as free wins. The rest, from budgets onward, buy their savings with intelligence, since each alters what the model can do. Those are called tradeoffs.